If colleagues in a Claude Team or Enterprise organization can't open a removed member's projects, one possible cause is that those projects use the new version of projects, which is in beta. In that version, the projects remain with the removed account and are unavailable to everyone else in the organization. Re-adding the account brings its projects back.